**Q: If structured outputs give me schema-matching JSON, is there any catch with Claude Sonnet 5.5?**

Use them wherever they're available. With structured outputs, the response text from Claude Sonnet 5.5 is JSON that matches your schema, and you have nothing to dig out of surrounding prose.

The catch shows up on tasks that need a few steps of working out, for example applying a shipping-discount rule to an order. Because the text contains the JSON and nothing else, the model's thinking is the only place it can work through the problem. When Claude Sonnet 5.5 skips thinking, its answers on such tasks can be less accurate, even though the shape is correct. For these requests, use adaptive thinking rather than `between_tools` (the setting without up-front thinking), and ask the model to think first.